The monitoring dashboard is all green, yet users of an internal assistant complain that some security questions never get a proper answer. The site reliability engineer on call checks the logs of the service, which calls Claude Opus 5 through the Claude API, and finds only 200 responses. Her alerts look at status codes alone.

The explanation is how the Claude API reports safeguard blocks. Until fallbacks are configured, a request blocked by the safeguards of Claude Opus 5.6, Opus 5.5, or Opus 5 returns a 200 response with a stop reason, and no other model takes over. A successful status code therefore doesn't show that the request was answered.

She should have the service inspect the stop reason in each response. If the team wants blocked requests passed to another model, it must opt into fallbacks and configure them, since automatic switching isn't active by default on the API.